While adding a "how much have we consumed" panel to an internal tool, an engineer at a language-learning app copies the address and service account from the chat backend. Before testing, she wonders whether reporting calls need something different.

On Claude Models on Google Cloud (Anthropic managed), two things need checking. The first is the address. The workspace, usage, cost and rate limit endpoints, the Activity Feed and the Safety Cases API (beta) all use the base URL without the workspace, so a URL that includes a workspace is the wrong one for these calls.

The second is the permission. The offering has three predefined IAM roles, and `roles/claude.admin` is the only one of them that allows the usage, cost and Safety Cases API calls. Among the predefined roles, that is the one the panel's identity needs in order to read usage or cost data.